# Worked example: "Can I work from Europe for a month?"

An employee puts this question to the policy-lookup skill, part of the human-resources plugin in Anthropic's anthropics/knowledge-work-plugins repository. The wording comes from the skill's own tips, which prefer it to "international remote work policy" because it is plain language. A companion tip favors specificity, noting that "PTO for part-time employees in California" gets a better answer than "PTO policy."

The question lands in the Remote Work topic, which spans WFH (work-from-home) policy, remote locations, equipment stipend and coworking. Other questions would fall elsewhere. Booking policy, per diem, expense reporting and approval process sit under Travel. Professional development budget, conference policy and tuition reimbursement are Growth. Code of conduct, harassment policy and conflicts of interest are Conduct.

The skill gives Claude five steps. Claude is to search the knowledge base for the relevant policy document, give a clear plain-language answer, quote the specific policy wording, note exceptions or special cases, and say whom to contact for edge cases. The reply goes into this markdown template:

```markdown
## Policy: [Topic]

### Quick Answer
[1-2 sentence direct answer to their question]

### Details
[Relevant policy details, explained in plain language]

### Exceptions / Special Cases
[Any relevant exceptions or edge cases]

### Who to Contact
[Person or team for questions beyond what's documented]

### Source
[Where this information came from — document name, page, or section]
```

For the Europe question, Quick Answer would respond directly in one or two sentences, Details would explain what the company's policy says, and Source would name the document, page or section it came from.